**`~~compensation data` in the HR plugin**

`~~compensation data` is one of the connector placeholders in the HR plugin of Anthropic's knowledge-work-plugins repository. It refers to whatever tool the user connects in the compensation data category. The plugin includes no MCP (Model Context Protocol) server here. Instead it names three options: Pave, Radford and Levels.fyi. The ATS and HRIS categories likewise have no included server.